**Keeping a workspace between chat turns**

In a fitness coaching app, Claude turns a runner's history into a tidy file on the first turn. On the second turn the file is missing, and the developer resorts to rebuilding it each time.

With the Claude API's code execution tool, every request starts in a new sandboxed container unless an earlier container's ID is passed back. When Claude runs code, the response carries a top-level `container` object holding the container's `id` and an `expires_at` timestamp.

To keep working in the same place, the app saves that `id` and sends it in the top-level `container` parameter of the next request. The file from the first turn is then still there.

An expired container can't be reused, and referencing one returns an error. In that case the app resends the request without `container` to get a new one.